Snapchat Ads by Markifact is a plugin listed in the Claude marketplace. Its stated purpose is to let a person create, manage and report on Snapchat Ads in Claude. The name identifies both the advertising platform that the plugin works with, Snapchat Ads, and Markifact, whose Snapchat Ads MCP the listing describes as doing the work of building ads, managing them and pulling reports.